**Why not just let each person set up their own Claude Cowork plugins however they like?**

Anthropic's guide "Deploying Claude across your organization" recommends provisioning plugins at the admin level instead. It warns that when individuals adopt AI tools without oversight, the result is shadow AI: dozens of private workflows that nobody can see, audit or improve. According to the guide, admin-provisioned plugins bring three benefits to a Claude Cowork deployment. They make things consistent across teams, they put security controls in place from the very first user, and they provide a single place to push updates whenever a workflow is improved.